Ingrid writes a nightly script that calls `claude -p` several times, picking up the earlier conversation with `--continue`. She fears that the web lookups from all those runs add up to one shared total, and plans to break the history apart to avoid it.

She can keep the history. In Claude Code's non-interactive mode with `-p`, and in the Agent SDK, the WebSearch limit applies per turn, not per session. A turn lasts from a message she sends until Claude finishes responding. The limit resets when she sends the next message after that or starts a new `claude -p` run, even with `--continue` or `--resume`. If a single turn needs more searches, she can raise `CLAUDE_CODE_MAX_WEB_SEARCHES_PER_SESSION` or set a refill rate with `CLAUDE_CODE_WEB_SEARCH_REFILLS_PER_HOUR`.